**Q: What happens between enabling a plugin and its MCP tools showing up in Claude Code?**

The mcp-integration skill from Anthropic's plugin-dev plugin lays out five steps for a plugin's Model Context Protocol (MCP) server:

1. The plugin loads.
2. Its MCP configuration is parsed.
3. For a stdio server, which runs as a local process, the server process is started. For SSE, HTTP or WebSocket (WS) servers, a connection is established instead.
4. The server's tools are discovered and registered.
5. The tools become available under names of the form `mcp__plugin_...__...`.

Only step 3 differs by server type. The full naming format the skill gives is `mcp__plugin_<plugin-name>_<server-name>__<tool-name>`.